When a command isn't found right after installing the Claude Platform CLI with `go install`, the fix is to add Go's bin directory to the PATH. This line belongs in `.zshrc`, `.bashrc` or whichever profile the shell reads:

```sh
export PATH="$PATH:$(go env GOPATH)/bin"
```

It works because Go writes the `ant` executable to `$GOPATH/bin` if GOPATH is set, or to `$HOME/go/bin` otherwise. To confirm which base directory a machine uses, run `go env GOPATH`.